Platform engineer Yusuf would rather keep the list of bot identities in its own file than in the workflow. While wiring it up, he considers checking out the pull request's branch so the workflow can find the file.

In Agent Approval Check, the GitHub Action from anthropics/claude-code-action that requires human approvals on agent-authored pull requests, the `config_file` input does what he wants. It is empty by default and takes a path to an agent-identities YAML file that replaces the inline inputs. His checkout idea is the one to avoid. If `config_file` is set, the workflow must check out the **base** branch to read it, which is the default behaviour of `actions/checkout` under `pull_request_target`. It must never check out the PR head ref, because the pull request's author would then control the config and could bypass the check.